The slides Claude made for a law school's open day have the right colors, but the headings are in the wrong typeface. The communications officer is puzzled, because the school's font is named right there on the brand page, and he has been restyling each slide by hand.

That page is the school's design system in Claude, which records its colors, type and components and is in beta on Pro, Max, Ultra, Team and Enterprise plans. A name alone isn't enough: Claude can't use a font that is named on the page but has no file. When fonts come out replaced by other fonts, a missing file is the thing to fix.

He opens the design system's page and uploads the font files in the **Typography** section.